**Estimating a ticket: "switch our k3s jobs to federated Claude API auth." What could block us on day one?**

Check three prerequisites for Workload Identity Federation (WIF) on Kubernetes:

1. The API server has `--service-account-issuer` configured. Most distributions set it by default, and kubeadm clusters typically use `https://kubernetes.default.svc.cluster.local`. Your platform team can confirm the value.
2. Anthropic can obtain the JWKS, the keys that validate token signatures. Either the endpoint is reachable from the public internet over HTTPS on port 443, or you fetch the keys from inside the cluster and register them in `inline` mode.
3. You have permission in the Claude Console to create service accounts, federation issuers and federation rules for your Anthropic organization.

You should also know those three WIF resource types before starting.